Roles built by hand from a teammate's notes won't pass activation for a recycling firm's pickup-query assistant. The first `message` starts with "Anthropic could not assume the verify role".

For an Amazon S3 bucket registered as External Storage in Enterprise Frontier Safeguards (in beta), the Admin API's activate request calls for three checks, taken in this order:

1. The IAM role names. A new bucket whose roles have fixed names, such as `anthropic-efs-ingest`, fails this check. The remedy is to delete the External Storage, register a new bucket name and use Anthropic's setup file.
2. The origin of the setup. If the names aren't fixed, confirm that the setup was created from that file.
3. AWS organization policies, one of which may be blocking Anthropic.

The engineer finds `anthropic-efs-ingest` among the roles, so the first remedy applies.